**Code review: a model router for Claude API conversations with preserved thinking**

The change under review picks a model for each turn and replays earlier `thinking` blocks. It carries these comments:

```python
# 1. Changing `model` edits the conversation, so the prefix check will fail.
# 2. prefix_mismatch_behavior = "error" will alert us when a switch loses thinking.
# 3. Thinking blocks are only readable by the model that wrote them.
model = "claude-opus-5" if easy_turn else "claude-fable-5-1"
```

**Comment 1 is wrong.** The prefix check compares the conversation before a block with the conversation record in that block's `signature`. The signature does note the producing model, along with that record and the previous thinking block, but the request's `model` field is not inside the record. Swapping it counts as no edit, so the swap alone never trips the prefix check.

**Comment 2 is wrong too.** `"error"` surfaces edits. A model switch stays quiet under it, because compatibility between models is handled by a different test, the model check, and that test cannot be configured to raise an error. Unreadable blocks are dropped and the request proceeds. Any alerting built on this assumption would never fire for the easy turns here, where Claude Opus 5 loses the Claude Fable 5.1 blocks.

**Comment 3 is too strict.** A block passes the model check for its own producer and also for a fixed set of other models. Claude Fable 5.1, for instance, reads thinking produced by Claude Opus 5, so the hard turns in this router can use reasoning from the easy ones.

Please rewrite all three comments before merging.